An integrations developer, Clara, is writing alerts for a service that edits Claude Tag network rules. She wants forbidden responses and conflict responses sorted into separate alert groups, each labelled with an exact reason rather than a bare status.

For Update Bundle Domain, the beta Claude API endpoint that changes a Bundle Domain (a network rule of a Bundle), she reads `error.details.error_code` from the response body. Five codes arrive with HTTP 403:

- `api_key_scope_missing`
- `claude_tag_writes_not_enabled`
- `compliance_configuration_restricted`
- `organization_level_scoped_api_key_required`
- `remote_sessions_not_enabled`

Two codes arrive with HTTP 409:

- `domain_already_exists`
- `slack_channel_set_up_settings_conflict`

Clara maps the first group to one alert and the second to another, with the code in the alert title. Her handler leaves room for the endpoint's HTTP 400 codes and for the general HTTP errors that any method can return.